**Q: Writing to the prompt cache on the Claude API costs the same as ordinary input tokens, right?**

No, cache writes carry a premium, and it depends on how long the cache entry lives. In the price snapshot of the Claude Cookbook notebook "Cost Optimization on the Claude API" (August 9, 2026), a 5-minute cache write costs 1.25 times the model's input token price, and a 1-hour cache write costs 2.00 times. With that snapshot's $5 per million input tokens for `claude-opus-5`, that works out to $6.25 per million tokens for 5-minute writes and $10 per million for 1-hour writes. These multipliers are hardcoded from list prices at the time of writing and are subject to change.